**Rules for renaming a memory store**

A new label for a memory store (a container for agent memories) on the Claude API needs at least 1 character and no more than 255, and control characters are not allowed in it. An empty string falls below that minimum, even though an empty string is the way to clear the store's description. The label is sent to `POST /v1/memory_stores/{memory_store_id}`, the beta Update a Memory Store endpoint, in the optional `name` parameter, which accepts a string or null.

```json
{"name": "customer-history"}
```